GovTribe, which lets users search U.S. government procurement and spending data from Claude, lists four tools devoted to federal grants. Their names are Search_Federal_Grant_Opportunities, Search_Federal_Grant_Awards, Search_Federal_Grant_Sub_Awards and Search_Federal_Grant_Programs. They sit in the Claude marketplace listing as a group separate from GovTribe's federal contract tools, which use the prefix Search_Federal_Contract_ rather than Search_Federal_Grant_.